**CI pushes a file from our repo into a Claude Tag Bundle's instructions on each merge. Gotchas?**

Plan for two. First, the Claude Tag API (beta, Claude Enterprise organizations only) doesn't treat the field as free-form: replacement text has to follow the rules for Bundle instructions. Check your file against those text rules before the pipeline sends it.

Second, a merge doesn't reach work in progress. Sessions that were already running when the update went through don't receive the new text, and only sessions that start afterward do. Verify a deployment in a newly started session.

A Bundle is a named set of access that is attached to Slack channels or workspaces, and all of its attachments share the same instructions. Each push therefore changes the text everywhere the Bundle is attached.